A company set up its contract positions for selling only. Now an operations manager is evaluating a vendor's product, submits the vendor's confidentiality agreement, and wants a quick verdict.

Under the nda-review skill in Anthropic's `commercial-legal` plugin, Claude reads the config section that matches the company's side, either `### Sales-side playbook` or `### Purchasing-side playbook`, and notes the side in the output so the reviewer knows which playbook was applied.

Evaluating a vendor's product makes this deal purchasing-side. If that section is `[Not configured]`, the skill tells Claude to stop and direct the user to run the setup interview for that side:

```
/commercial-legal:cold-start-interview --side <side>
```

Triage cannot proceed until the matching side has been configured this way.